# How to Set Up a Repository So Claude Can Check Its Own Work

These steps, from Claude Academy's AI-native SDLC playbook, give Claude a feedback loop: a check that it runs and iterates against before a person looks at the code.

**Before you start.** The practice has no prerequisites, but it does need infrastructure. You need a test suite and a build, each of which runs locally with one command. For UI work, Claude must also be able to see the result, through either a browser tool or a screenshot utility wired in via MCP (Model Context Protocol).

**Step 1: Reduce each check to one command.** If checking the work today takes a sequence of commands and some knowledge of the environment, wrap it in a single target such as `make test` or `npm test`. The target has to exit non-zero on failure.

**Step 2: Record the commands.** Open CLAUDE.md, the file that holds your instructions for Claude. In its Commands section, list every command together with an example of a healthy output.

**Step 3: Make verification part of "done."** This instruction also lives in CLAUDE.md. A one-line version reads: "Run the tests before reporting a task complete, and show the output."

A fuller verification block for a project that uses `make` looks like this:

```markdown
## Verifying your work

- Build: make build (must finish with "Build succeeded")
- Test: make test (all green; never skip or delete a failing test)
- Lint: make lint (zero warnings)

Run all three before reporting any task complete, and paste the output.
If a test fails, fix the code, not the test.
```

Each bullet pairs a command with its passing condition, and the last two lines state when to run the checks and how to respond to a failing test.